A landscaping firm's quote generator is used only part of the year. When the developer wakes it up after a long break, the Claude API calls no longer work, though nothing was deployed. The configuration lists three model IDs, tried in order as a home-made backup chain, and all three belong to retired models:

| Model | Full ID | Retired |
|---|---|---|
| Claude Opus 4.1 | `claude-opus-4-1-20250805` | Aug 5, 2026 |
| Claude Sonnet 4 | `claude-sonnet-4-20250514` | Jun 15, 2026 |
| Claude Opus 4 | `claude-opus-4-20250514` | Jun 15, 2026 |

Retired models are no longer available. The dates apply to the Claude API, Claude Platform on AWS, Claude Models on Google Cloud (Anthropic managed) and Microsoft Foundry, while Amazon Bedrock and Google-managed Google Cloud models set their own schedules.

For both retired Opus models the suggested replacement is `claude-opus-5-6`. The current Sonnet is `claude-sonnet-5-6`.